**Analysis, scorecard and participant scopes in Zoom Revenue Accelerator**

`zra:read:conversation_analysis`, `zra:read:conversation_scorecards` and `zra:read:conversation_participants` are read scopes among Zoom Revenue Accelerator's granular OAuth scopes, and each has an `:admin` form too. The granular scopes reference of the partner-built Zoom plugin for Claude assigns the first to "Get conversation content analysis", the second to "Get conversation scorecards" and the third to "Get conversation interactions".